Training data that runs up until October 2026 is what two Claude models share: Claude Sonnet 5.6 and Claude Opus 5.6. That date is four months later than the June 2026 cutoff of Claude Sonnet 5.5 and Claude Opus 5.5. For anything that happened after October 2026, answers from the two 5.6 models may be inaccurate, because those events lie beyond the end of their training data.